Shrinking a command-line changelog generator with R8 cut its size nicely, but the maintainer is nervous. He knows that libraries which look up classes by name at runtime can break when a shrinker removes or renames code, so he has started listing Claude-related classes to protect by hand.

That list is probably unnecessary. The Anthropic Java SDK does use reflection, yet it remains usable with both ProGuard and R8, because the `anthropic-java-core` artifact is published with a configuration file containing keep rules, the directives that tell a shrinker what to leave intact. A project that depends on `anthropic-java` already gets `anthropic-java-core` with it.

ProGuard and R8 should detect and use the published rules automatically. If a particular build does not pick them up, the maintainer can copy those keep rules manually into his own configuration.